Two gaps matter to a developer who wants a Mythos model to write summaries at the application's request on Google Cloud or Foundry. First, Microsoft Foundry (hosted on Azure) lists zero Mythos models for on-demand compaction. Second, Claude Mythos Preview is missing from both Claude Models on Google Cloud offerings (Anthropic managed and Google managed) and from Microsoft Foundry (hosted on Anthropic). What those three do list for this Messages API beta is Claude Mythos 5, Claude Mythos 5.1 and Claude Mythos 5.2.